Names stay fixed while a plugin is adapted to an organization's tools and workflows. A plugin keeps the name it started with, each skill being customized keeps its own, and directories, files and the name fields for the plugin and skill are all left as they were. Claude receives this instruction from cowork-plugin-customizer, the customization skill in Anthropic's cowork-plugin-management plugin.